**Why does git clone fail when the GitLab connector is connected in Claude Tag?**

*The token has `api` scope and Claude reads our issues without trouble. Cloning our private project over HTTPS fails, though. Wrong scope?*

Your scope isn't the cause. The Claude Tag GitLab connector is API-only: its token authenticates requests to the GitLab API and does not authenticate git. Over HTTPS, that means cloning a private project fails, and pushing to any project fails, even with the connector set up correctly.

Claude can still read and search the project through the API if you give it the full project URL. To get a repository cloned into the session workspace, it has to be connected through GitHub instead, which uses the separately installed Claude GitHub App.